An in-house employment lawyer has spent three weeks logging interviews and emails about a complaint in a warehouse team. Her general counsel now wants a written report, and she needs to turn the running record into a formal document.

The internal-investigation skill in the employment-legal plugin, part of Anthropic's claude-for-legal GitHub repository, handles this in Mode 4, which drafts or updates the investigation memo. The skill is a shared framework that is not invoked directly, so she reaches Mode 4 through a command:

```
/employment-legal:investigation-memo
```

Saying "draft the memo" or "update the memo" triggers the same mode. If no memo exists yet, the skill has Claude produce a first draft from the investigation log. If one exists, it has Claude update it. The plugin treats every output as a draft for attorney review, not a legal conclusion.